Diners using a wine-pairing chat wait longer for the first word of each answer as a tasting menu goes on. The developer wants to stop uploading the whole exchange every time, and he plans to delete his caching markers afterward, reasoning that unsent history must be free.

Message threads, a beta feature on the Claude Platform, solve the first half. While a thread lasts, the conversation is no longer resent, and time to first token drops.

The second half of the plan would be a mistake. Threads lower latency, not cost, because the model still reads the whole conversation on each turn. The discount on that repeated reading comes from prompt caching, so `cache_control` stays on every request. He adopts threads for the faster start and keeps caching for the smaller bill.